`cwd` is the Claude Agent SDK option, in Python and TypeScript, that sets the working directory where the SDK looks for project-level inputs. When `cwd` is unset, the process's current directory is used. The project `settings.json` file is tied strictly to this directory: it loads from `<cwd>/.claude/`, and the SDK does not fall back to a parent directory when the file is absent there.